**Run time of the end-to-end evaluation with re-ranking**

The end-to-end evaluation with re-ranking in the Claude Cookbook guide "Retrieval augmented generation" (July 2, 2024) generates an answer for each of 100 questions and has an LLM judge grade it. With Claude 3 Haiku generating and Claude 3.5 Sonnet judging, the recorded run averaged about 6 to 7.5 seconds per question, roughly 10 minutes in total. Running accuracy was printed every 10 questions:

```
Processed 10/100 questions. Current Accuracy: 1.0000
```

Running the evaluations in full may hit rate limits, depending on usage tier.